The HR sources checklist in the internal-investigation skill (employment-legal plugin, Anthropic's claude-for-legal repository) is the template for harassment, discrimination and retaliation matters. Among its items are interviews of the complainant, the respondent and witnesses, with witnesses identified from the complainant's and respondent's accounts. It also calls for email and messaging review of the parties over the relevant date range, the respondent's HR records (performance history, prior complaints, prior discipline), any prior complaints against the respondent in the HR system, comparator data on how similar situations were handled, and calendar records for meetings or events mentioned in accounts.